A systems analyst at a toy brand keeps an inventory of every action that software connected to the company's ERP can call. A team wants to use Claude with Fulfil, the ERP they run on, so she needs the exact names for her records.

The Fulfil connector for Claude provides 15 tools:

- `discover_tables`
- `execute_report`
- `fetch`
- `get_model_jsonrpc_api_docs`
- `get_model_rest_api_docs`
- `get_model_schema`
- `get_report_page`
- `get_report_schema`
- `get_table_schema`
- `list_models`
- `list_reports`
- `query_data_warehouse`
- `rpc`
- `search`
- `search_fulfil_docs`

Alongside the names, she can note what the connector lets Claude do: answer questions from Fulfil records, run built-in reports, run read-only SQL against the data warehouse, consult model schemas and REST and JSON-RPC API docs, and make writes that follow the same permissions and workflow rules as the Fulfil app.